# Plan Review: Rolling Out Unified Claude on Claude Enterprise

An Owner at an organization on usage-based billing drafted a plan for unified Claude, the experience that brings chat and Claude Cowork together. A colleague commented on each line.

**Draft: "Set `Default model` so that members can't use other models."**
That is the wrong setting. `Default model` chooses only the model on which new conversations start. It still matters, since model choice affects spend directly and the default shapes what most members run daily. Deciding which models are available at all is the job of `Model access`. Both can be set for the organization or for a custom role.

**Draft: "Model settings will stop usage at our budget."**
Spend limits determine where usage pauses. Model settings change how fast members arrive at that point, and spend limit increase requests let members continue. The plan should also say whether model choice is set centrally or left with members, as either is possible.

**Draft: "Pilot with our five heaviest Cowork users."**
A pilot is optional, but it teaches the most when the group resembles the organization. Mix the functions and add members who have never used Cowork. Consider two weeks of usage monitoring and feedback, then expand in waves.

**Draft: "Send finance the monthly total, once."**
Pair the spend with the work. Begin with how much is being spent, shown as a trend and by team. Then show what it goes toward, using smart reports for workstreams and output types and surveys for members' own accounts. Decide last whether the spend makes sense. Assign a person or team to repeat the review regularly, because the mix of work may take time to settle.